**Claude still answers after Respond in all channels is off**

On the Enterprise plan, Claude may keep replying in a Slack workspace although the Claude Tag switch **Respond in all channels** has been turned off. A workspace whose own enable switch is on is exempt from that default, and launching setup for a single workspace turns the switch on. Check the top of the **General** tab on the workspace's page for **Enable Claude Tag in this workspace**.